**The `hooks` field in a Claude Code plugin manifest**

The `hooks` field of a Claude Code plugin's `plugin.json` manifest takes one of two types: a string giving the path to a JSON file, or an object holding the hook configuration inline. Its default is `"./hooks/hooks.json"`.

```json
{
  "hooks": "./config/hooks.json"
}
```

The plugin-dev manifest reference recommends inline configuration for simple plugins (under 50 lines) and an external JSON file for complex plugins. When a plugin has multiple hook sets, it advises separate files for the different contexts.